**`agent` on a session thread (Amazon Bedrock)**

`agent` is the field of a session thread object that holds the resolved agent definition for that thread in the beta Claude Managed Agents API on Amazon Bedrock. It is a snapshot of the agent taken when the thread was created. One thing is absent from it: the multiagent roster is not repeated at the thread level. To get the roster, read the `agent` of the session.